**Questions and answers on "Claude Rearview Roadmap Review: November 2026"**

*When was this Anthropic webinar scheduled?*
The date was November 19, 2026, and the announced time was 1:00 to 2:00 PM PT, which is Pacific Time.

*Who was to present it, and from what angle?*
Anthropic invited attendees to join its product team for a live look back at what had shipped. The billing said the review would include what each change means for an organization's admins and users. Steph Soderborg, of Product Strategy & Operations at Anthropic, was named as featured speaker.

*Which parts of the product range did the announced topics span?*
Three were named in the list of what attendees would learn: Claude apps, enterprise controls and the Claude Platform. The webinar was to explain what changed across them.

*What was on offer for administrators in particular?*
One topic was which recent launches were ready to turn on, and the admin settings that come with those launches. Another was where to find setup guides, which Anthropic said it would point to for everything covered in the session.

*Was a demonstration planned?*
Yes. According to Anthropic's event page, "One launch gets a full demo, with 15 minutes of open Q&A." The demo was to be live and to show how that single launch works end to end.